Two questions settle whether an existing key can manage a Claude Platform organization through the Admin API. Is the key scoped to the organization? Without that scope it isn't an accepted credential. What may the account linked to the key do? The key holds exactly that account's permissions. These checks apply to personal keys and service account keys. Even a qualifying key can't reach endpoints that accept only an `org:admin` access token, which by default include sensitive actions in a Claude Console organization, such as inviting a member.